A request from a government that reaches too widely, or that is unclear about what user information it seeks, can be turned down by Anthropic. Overbreadth and vagueness are both stated grounds on which Anthropic may refuse. This possibility of rejection appears in Anthropic's policy on governmental requests for user information, alongside Anthropic's commitment to evaluate each request for legal validity.